# Briefing: Transaction Ledger and Rollup Breakdown in TRES Finance

Two TRES Finance transaction reports share one structure. Both are documented in the report catalog of the tres-report-advisor skill, part of the TRES Finance plugin for Claude Code.

**Transaction Ledger.** This Transaction Report, API type `BASIC_RAW_TRANSACTIONS`, is a single raw_data tab. According to the catalog, it is the lightest and fastest transaction export. Filters set in the UI before exporting carry over into the export. Eleven key columns are listed: Timestamp, Sender Address, Receiver Address, Token Amount, Fiat Value, Classification, Chain, TX Hash, Wallet Name, Sub Type and Is Internal. The catalog's use cases are monitoring transactions daily, sharing transaction data with external parties, feeding downstream systems and producing filtered ledger exports.

**Rollup Breakdown.** A rollup aggregates transactions into one entry, and this report, API type `ROLLUP_BREAKDOWN`, expands them again. Its one raw_data tab has 46 columns in the same structure as the Transaction Ledger, with Rollup Parent TX Hash added. There are three listed uses:

- verifying a rollup by comparing the sum of the individual transactions against the rollup entry;
- analyzing staking at the level of individual reward events;
- supplying audit detail in the form of individual transaction hashes.

**Condition to check first.** Rollup Breakdown is relevant only to organizations that use rollup/aggregation rules. Where no rollups are configured, the report is empty.